**Q: Something odd happened in my Claude Managed Agents session. I interrupted it while my custom tool was still working, and now there's a result for that call that my code never sent. Should I still send my real result when the tool finishes?**

Don't send it. In Managed Agents (beta), the server can close a custom tool call before your client answers, and an interrupt is one example of when that happens. The sign is what you saw: a result for the `agent.custom_tool_use` event's id, not sent by you, appearing on the thread that made the call.

Once it appears, the call is over. If the tool hasn't started, don't start it. If it is running, stop it. Send nothing further for that id. The server can close a call this way whether or not the event carried an `evaluated_permission` value.